**Q: A cursor that worked earlier now gets an error from the MCP server. My plan is to drop just that page and keep the other cached pages, since their TTLs haven't run out. Sound right?**

Drop all of them. According to the Model Context Protocol (MCP) specification, version 2026-07-28, if a pagination cursor becomes invalid, for example when the server returns an error for a previously valid cursor, the client SHOULD discard all cached pages and re-fetch the list from the beginning.

Refreshing a single page is the approach for a different situation: the page's `ttlMs` (its time-to-live in milliseconds) has run out, and the client re-fetches that page with its cursor. An invalid cursor calls for clearing every cached page of that list, including the ones that still look fresh.